When a request to retrieve a spend limit through `GET /v1/organizations/spend_limits/{spend_limit_id}` fails, the response may be one of the general HTTP errors that every Claude API method can return. The beta Get Spend Limit endpoint also lists one error code of its own, delivered with HTTP status 403. That code, found at `error.details.error_code` in the body, is `spend_limits_admin_api_writes_not_enabled`.